**Failure on the summarizing call itself**

An application on `claude-mythos-5-1` rewrites its `system` prompt and then asks the Claude API to compact the history, a beta feature under `compact-2026-09-04`. That very call can fail, before any follow-up turn is sent. The history contains thinking blocks, and the call verifies them against the conversation they came from using the prefix check. Altering `tools` or editing a message can have the same effect. The outcome of such a mismatch is controlled by `thinking.block_binding.prefix_mismatch_behavior`, which needs the `thinking-binding-controls-2026-08-01` beta header.